An office manager at a small architecture firm receives project images from many people. Site visits produce phone photos, the hired photographer sends unprocessed camera files, and the designer hands over layered working files and PDFs. She needs them turned into a format that everyone in the office can open, and she is unsure whether one tool covers such a mix.

The Contenta Converter plugin in the Claude marketplace includes a component named contenta-image-processing, and its description says to use it when the user asks to convert image formats. The formats named there include camera RAW, HEIC, AVIF, JPEG XL, PSD and PDF. Her request to the AI agent to convert the project files is therefore the kind of request the component is meant for. It carries out the conversion with the Contenta Converter CLI (`contenta`), and the plugin runs locally on a Windows PC.